A researcher may want to stop re-explaining a project to Claude, to receive a weekly report of new papers, and to judge whether a newly released model handles their work better. A workspace that holds knowledge of the research, a paper-finding agent and a benchmark of five tasks answer those three needs. Learners build all of them in AI Fluency for Scientists, the beta course on Claude Academy.